Failing over from one Claude platform to another is possible, and so is running workloads on several platforms. A team on the first-party Claude API or on Amazon Bedrock that looks for a failover target with a different capacity pool has one in Claude Platform on AWS, whose pool is shared with neither of those two.